To test its error screen, the team behind a veterinary scheduling assistant starts a Claude approval request with a return address it never registered. The browser never comes back, and the error handler never runs.

That is the expected behavior of Claude Platform OAuth, which is in beta. `auth.claude.com` delivers errors to an app's redirect URI only when the request's `redirect_uri` matches a URI registered on the app. With any other value, it doesn't redirect the browser.

The test needs a registered address that follows the format rules. Every redirect URI must use HTTPS, and none may contain a fragment (a part beginning with `#`). HTTP is allowed only for local-development URIs on `localhost`, `127.0.0.1`, or `[::1]`. So `http://127.0.0.1:8080/callback` is acceptable on the developer's machine, while a shared test server needs something like `https://test.example.com/callback`.